**Q: Several teammates are bringing their personal Claude accounts into our organization. Can I follow those moves in the Compliance API, and what are the events called?**

Yes, `GET /v1/compliance/activities` tracks these account migrations with three activity types:

- `account_migration_started` means the account's data, including conversations, projects and files, is being moved from the member's personal account into the organization.
- `account_migration_completed` means the migration finished and the migrated data is now part of the organization.
- `account_migration_failed` means the migration did not complete.

The `activity_types[]` query parameter accepts these values, so you can limit the feed to migration records. It cannot be combined with `exclude_activity_types[]` in the same request.